`UIStateTemplate` is the TypeScript type for a UI state template, the definition of a data structure in the email-agent demo (anthropics/claude-agent-sdk-demos). A template is a file in `agent/custom_scripts/ui-states/` that imports the type from `'../types'` and exports a `config` with four fields: `id`, `name`, `description` and `initialState`.

```typescript
// agent/custom_scripts/ui-states/my-state.ts
import type { UIStateTemplate } from '../types';

interface MyState {
  items: Array<{ id: string; name: string }>;
  count: number;
}

export const config: UIStateTemplate<MyState> = {
  id: 'my_state',
  name: 'My State',
  description: 'Description of what this state represents',
  initialState: {
    items: [],
    count: 0
  }
};
```